The Meeting SDK iOS Guide, which belongs to the partner-built Zoom plugin for Claude in the anthropics/knowledge-work-plugins repository, closes its list of practical guidance with a step on diagnostics: "Add explicit permission and audio route diagnostics." Two kinds are named for an iOS Meeting SDK integration, one for permissions and one for the audio route, and the guide asks that they be explicit.